# Worked Example: One Project with the WorkOS Plugin for Claude

Consider a developer who wants to add WorkOS AuthKit to a new project and has never opened a WorkOS account. The developer is using the WorkOS plugin from the Claude marketplace, which supplies integration skills for AuthKit, SSO, Directory Sync, RBAC, Vault, Audit Logs, migrations, and API references.

**The first request is to set up AuthKit.** For new AuthKit setups, the plugin's `workos` skill says to begin with this command:

```
npx workos@latest install
```

The missing account is not an obstacle, according to the plugin's marketplace listing. It states that the command works with no WorkOS account and that it provisions an environment, which the developer can claim at a later time.

**The second request is a question about the Sign-in endpoint.** This also belongs to the `workos` skill. It is meant for moments when a user asks for a WorkOS docs URL, a term, or a dashboard field, and its description cites the Sign-in endpoint and initiate_login_uri as examples.

**The third request is to embed the User Management widget.** Here the relevant skill is `workos-widgets`, which is meant for implementing, embedding, or debugging a WorkOS Widget. User Management is one of four widgets that the skill's description names. The other three are User Profile, Admin Portal SSO Connection, and Admin Portal Domain Verification, so a later request to debug any of them would fall to `workos-widgets` as well.